**What OAuth scopes cover live streaming a Zoom webinar, including the join token?**

Three endpoints are involved, as listed in the Zoom plugin's granular scopes reference in Anthropic's knowledge-work-plugins repository. "Get live stream details" uses `webinar:read:livestream`, and "Update a live stream" uses `webinar:update:livestream`; both of these also have `:admin` and `:master` variants.

The join token has a differently named resource. "Get a webinar's join token for live streaming" uses `webinar:read:live_streaming_token` or `webinar:read:live_streaming_token:admin`, and the reference shows no `:master` variant for it. Watch the spelling as well: the stream scopes use `livestream` as one word, while the token scope uses `live_streaming_token` with underscores.